**My reading is that Anthropic's 2026 Agentic Coding Trends Report basically says engineers get replaced. Fair?**

That isn't its argument. The report acknowledges that agents handle more implementation work, but says engineers are becoming more "full-stack" in their capabilities rather than being replaced. It cites Anthropic's own research showing that engineers can now work effectively across frontend, backend, databases and infrastructure, areas where they may previously have lacked expertise. The explanation it gives is a division of labor: AI fills in knowledge gaps while humans provide oversight and direction.